**Q: What happens if my question to Claude spans several Consilio matters, or is a bit vague? And how would I check where an answer came from when using Aurora?**

Aurora's Claude marketplace listing addresses these cases under what it calls "AI-powered investigations." Aurora is a read-only connector that gives Claude access to Consilio data, and the listing makes three claims about its investigations.

First, Claude can follow an answer across matters, workspaces and documents in a single conversation. Second, ambiguous queries are automatically narrowed to the right context. Third, a direct source URL is cited on every record, which gives the user a link to check each record against. These are the listing's own descriptions of how the connector works.